On Friday evening a genealogy site's operator interrupts a large transcription job, planning to pick it up on Monday. The admin page labels the job "paused." That label promises more than Claude Managed Agents (beta) does.

The job is a workflow run, an execution of a dynamic workflow that the agent wrote. A `user.interrupt` on the primary thread stops the agent's turn and ends no run. Afterward the session's runs might pause or might keep running, and their events might not reveal which. Pausing isn't a safe parking spot either: a paused run's lifetime might keep passing, so by Monday the run can have ended with `timeout_error`.

The site should treat the state as unknown, handle `timeout_error` as a possible outcome, and act promptly. A `user.message` asking the agent to continue its runs, or to stop them, states the intent.